# Questions and answers: messaging Claude Code from a chat or a phone

**Is mentioning `@Claude` in a thread the same as using a Claude Code channel?**
No. The mention is Claude Tag, which spawns a cloud session from a channel or thread and suits tasks that start in a team conversation. A Claude Code channel is an MCP server that pushes events into a session already running on your machine.

**Which features start a new session?**
Cloud sessions and Claude Tag both begin a new cloud session for the work. A channel delivers its event to the local session you have open, and only while that session remains open.

**Can I ask about my local files from a messaging app?**
Yes, with a channel used as a chat bridge. You send the question from your phone through Telegram, Discord or iMessage, Claude works on your machine against your real files, and the answer returns to the same chat. Other people's direct messages reach the session only after you add them to the plugin's sender allowlist.

**How does that differ from Remote Control?**
Both involve a local session. Remote Control puts you in charge of that session from claude.ai or the Claude mobile app. A channel forwards events into it from non-Claude sources.

**Who can use channels?**
Channels are in research preview and need claude.ai or Console API key authentication, with feature-flag fetching on. Amazon Bedrock, Google Cloud's Agent Platform and Microsoft Foundry do not offer them. Team and Enterprise organizations must enable them, and each session opts in with `--channels`.